# Troubleshooting links and files in a Claude organization data export

These problems affect Team and Enterprise Primary Owners who have exported their organization's data. Two kinds of link are involved: the emailed download link for the export, and the links in the export's list of artifacts.

**The emailed download link fails.**
Check that you are signed in to your Claude account, which the download requires. The link also lasts just 24 hours from its creation and may be good for a single use. Repeat the export process to get a new link, then download the file right away.

**The artifact list looks incomplete after unzipping.**
Large exports may spread the list over several ZIP files, and those parts can overwrite each other. Unzip again, giving each file its own folder.

**No artifact link opens.**
Confirm that you are signed in with an active Claude account. Then check whether artifacts are turned off or unavailable for your organization, because the links don't open during that time.

**One particular artifact link won't open.**
Either the artifact is no longer available, or your account lacks access to it. The list includes users' private artifacts, but a link grants no permission. Private artifacts belonging to current or former users may stay closed to you even as Primary Owner.

**The link opens, but you want a copy that doesn't depend on it.**
Open the artifact and export or download it, if that option is available.